**The `email_labeled` event and its payload**

`email_labeled` triggers a listener when a label is added to an email in the email-agent demo from `anthropics/claude-agent-sdk-demos`. Listeners are TypeScript files that export a `config` and an async `handler`. For this event the first argument is not a bare `Email` but `{ email: Email, label: string }`, followed by a `ListenerContext`. The message is therefore read from `data.email`, and the label that was added from `data.label`.

```typescript
export async function handler(
  data: { email: Email, label: string },
  context: ListenerContext
): Promise<void> {
  if (data.label === "action-required") {
    await context.starEmail(data.email.messageId);
  }
}
```